The `Download` method of `client.Files` accepts a file ID as a string and returns an `HttpResponse`. The content of the Claude Files API file is then read from that response in one of two forms: `ReadAsStream()` supplies a stream, and `ReadAsString()` supplies text. With the Anthropic C# SDK at 12.41.0 or later, the call needs no beta header.

```csharp
using var download = await client.Files.Download("file_011CNha8iCJcU1wXNR6q4V8w");
await using Stream body = await download.ReadAsStream();
```